**When a listing narrows an MCP App's wildcard**

Consider a connector with a Verified listing in Claude's Connectors Directory that allows only `https://editor.example.com`, while its MCP App declares `https://*.example.com` for embedding. The declaration then matches just `https://editor.example.com`, the listed origin that falls within the wildcard. Had the listing allowed `https://*.example.com` or something wider, every host below `example.com` would match. Developers of directory connectors should therefore compare the listing's allowed origins with each wildcard that they put in `frameDomains`.